`evaluatedPermission` in Java and PHP, and `EvaluatedPermission` in C# and Go, are the SDK spellings of the `evaluated_permission` field in Claude Managed Agents (beta). The field shows tool calls that the server denied or paused. It appears on three event types, listed below. When a session is multiagent, list each thread's events as well.

```text
agent.tool_use
agent.mcp_tool_use
agent.custom_tool_use
```